An engineer at a logistics firm sees half a plotting script printed inside his report text, while the variable meant to hold the script is empty. The reply contains an opening `<code>` tag but no closing one.

He is using the Python function `extract_code_and_response` from the Claude Cookbook recipe "Using Haiku as a sub-agent" (March 13, 2024), which separates code from prose in a Claude response. It returns code only when it finds both `<code>` and `</code>`:

```python
if start_index != -1 and end_index != -1:
    code = response[start_index + len(start_tag) : end_index].strip()
    non_code_response = response[:start_index].strip()
    return code, non_code_response
else:
    return None, response.strip()
```

Here `start_index` and `end_index` are the positions of `start_tag` (`<code>`) and `end_tag` (`</code>`), with `-1` meaning not found. With either tag absent, the code value is `None` and the entire stripped response becomes the non-code text, which explains the fragment in his report.